**What else `filesRead` and `manifestDeps` match**

`filesRead` and `manifestDeps` are relevance signals in a Claude Code plugin's `marketplace.json` entry, used to decide when to suggest the plugin. The first matches file paths with globs, and the second matches dependencies in package manifests with regular expressions. Both cover more than the files Claude has read. They also match against files Claude has written or edited in the session, and against the project's auto-loaded `CLAUDE.md` memory files.